**How to add the memory tool to an agent on the Claude API**

The memory tool lets Claude keep notes in files outside the conversation. These steps take a Python agent from turning it on to handling its commands.

**1. Add the tool.** Put this entry in the tools list of your agent's requests:

```python
{"type": "memory_20250818", "name": "memory"}
```

The requests need nothing more. A tool you define yourself needs an input schema, but the memory tool needs no schema and no beta header.

**2. Watch for the request to save.** Suppose your agent is moving a large codebase to a new library version and must stay out of the payments folder. When Claude saves that rule, its response ends with a `tool_use` block, which is Claude's request to run a tool:

```json
{
  "type": "tool_use",
  "id": "toolu_01C4D5E6F7G8H9I0J1K2L3M4",
  "name": "memory",
  "input": {
    "command": "create",
    "path": "/memories/rules.md",
    "file_text": "Leave the payments folder alone. Another team owns it.\n"
  }
}
```

**3. Carry out `create`.** First confirm that the path points inside the memory folder. Next, write `file_text` to the real file that the path matches. Finally, send Claude a `tool_result` block with a short message, such as "File created successfully at: /memories/rules.md".

**4. Implement the other five commands.** Your code must handle each of them, and it must check the paths in these commands too.

| Command | What your code does |
|---|---|
| `view` | Returns a folder's list of files, or one file's text |
| `str_replace` | Replaces some text in a file |
| `insert` | Inserts text at a given line of a file |
| `delete` | Deletes a file or folder |
| `rename` | Renames or moves a file or folder |